**Placing a cache breakpoint after a conversation summary**

After Claude summarizes a conversation at your application's request, each later request begins its `messages` with that summary. If you use prompt caching and want a cache breakpoint positioned after the summary, the marker belongs on the summary block itself. In Claude Messages API terms, the summary is the `compaction` block produced by on-demand compaction (beta, header `compact-2026-09-04`), and the field to put on that block is `cache_control`.